**The Masnet plugin only shows purchase orders that my own company received, correct?**

Not quite, because it covers two directions. The `masnet-ordenes-de-compra` skill in the Masnet plugin for Claude looks up Mercado Público purchase orders (órdenes de compra) with Masnet, and that includes both the orders your company receives and the orders an agency issues. The skill is meant for when a person asks about their purchase orders, for example how many arrived. It is one of seven skills in the plugin, which is built for working with Chile's public procurement from Claude.